Grace inherited an older Zoom app and is comparing its permission list with that of a new app her team created. The old entries have two parts and the new ones are longer.

She is looking at two scope styles. According to the `zoom-oauth` skill of the partner-built Zoom plugin in Anthropic's knowledge-work-plugins repository, Classic scopes, the legacy kind for previously created apps, use the format `resource:level`, with user, admin and master levels. Granular scopes, the fine-grained kind for new apps, use `service:action:data_claim:access`. The skill gives this Granular example:

```
meeting:read:list_meetings:admin
```

Here `meeting` is the service, `read` the action, `list_meetings` the data claim and `admin` the access. The access part is empty for user level. Grace finds the complete comparison in `concepts/scopes-architecture.md`, with lookups in `references/classic-scopes.md` and `references/granular-scopes.md`.